# How to Handle a Sampling Request in an MCP Client

These steps are for maintainers of a Model Context Protocol (MCP) client that already supports sampling, the feature through which a server asks the client for an LLM generation. Protocol version `2026-07-28` deprecates it. New implementations SHOULD NOT adopt sampling, and existing ones SHOULD migrate to integrating directly with LLM provider APIs.

1. **Send the original call.** The client issues `tools/call` with id 1.
2. **Recognize the request.** A server that needs more information replies with an `InputRequiredResult`. Inside it is a `sampling/createMessage` request with the messages and tools.
3. **Hold the first review.** Present the request to the user, who can approve or modify it, before forwarding it to the LLM.
4. **Apply `toolChoice`.** The field `CreateMessageRequest.params.toolChoice` states how the model may use tools. Under the default, `{mode: "auto"}`, the choice belongs to the model. Under `{mode: "required"}` the model MUST call at least one tool before it completes, and under `{mode: "none"}` it MUST NOT call any.
5. **Keep to the two roles.** The sampling specification is designed for multiple provider APIs, such as Claude, OpenAI and Gemini, and it uses only "user" and "assistant". Tool use requests from the model go into `CreateMessageResult` with the "assistant" role. Tool results come back in "user" messages.
6. **Hold the second review.** Show the LLM's generation to the user for approval or modification before it goes to the server.
7. **Replay the request.** Send a new `tools/call` with id 2 that returns the approved response to the server.

Steps 3 and 6 are the flow's two human-in-the-loop points. For trust, safety and security, there SHOULD always be a human who is able to deny sampling requests.